# A conversation about irreversible calls in Claude Managed Agents

*Two engineers are deciding which session actions in their admin tool for Claude Managed Agents (beta) need a confirmation prompt.*

**Priya:** Delete needs one. In the Python SDK, `client.beta.sessions.delete(session.id)` permanently wipes the record, the events and the sandbox. Archive keeps the history.

**Tomas:** Should the prompt warn that the agent goes too?

**Priya:** It doesn't go. Agents survive, and so do memory stores, vaults, skills, environments and Files API uploads. The warning should cover files the session generated. Those vanish with its filesystem, so people must download them first. The button should also be disabled while the status is `running`, since that session can't be deleted until a `user.interrupt` event, sent by itself, brings it to `idle`.

**Tomas:** I'd skip the prompt on "remove budget". That only lifts the cap on list cost, and someone can set it again.

**Priya:** They can't. A non-null `budget` is accepted only while the session has a budget. After removal there is no way back, and sessions created without one are in the same position.

**Tomas:** Then I want to find every place we do it. What do I search for?

**Priya:** The raw form is `"budget": null`. Python has `budget=None`, TypeScript `budget: null`, Ruby `budget: nil` and C# `Budget = null`. Java uses `.budget(Optional.empty())` and Rust `.budget(Nullable::Null)`. In Go it is `Budget: param.NullStruct[anthropic.BetaManagedAgentsBudgetLimitParam]()`, in PHP `requestOptions: ['extraBodyParams' => ['budget' => null]]`, and in CLI scripts `--budget null`.